**We turned on Claude's Mobile app restriction half an hour ago, and a developer's Claude Code session is still updating on his phone. Is something broken?**

Probably not. A change to this Team and Enterprise setting takes up to 15 minutes, and things that were already open can outlast it:

- Open Claude Code and Cowork screens can keep updating. Most stop within an hour, but on some older app versions an open Claude Code session has no time limit.
- Voice calls that are already open continue until they end, for up to about an hour.
- An open browser tab may keep showing what it has for a while.
- On older Claude for iOS versions, files and images already on screen may still open.